**Q: I wrote a generic Go helper that accepts `*pagination.PageCursor[T]`. It works for Bedrock agents and memory stores, but the compiler rejects the session list. Aren't all the lists the same type?**

They aren't, and sessions are the odd one out. In the Anthropic Go SDK, the beta method `client.Beta.Bedrock.Sessions.List` sends GET /v1/sessions and returns `*pagination.BidirectionalPageCursor[anthropic.BetaManagedAgentsBedrockSessionListItem]`, a different page type from the one your helper expects.

The `List` methods for Bedrock agents, agent versions, session events, threads, thread events and memory stores all return `*pagination.PageCursor`, so your helper fits those. Handle the session list separately.

```go
// params is an anthropic.BetaBedrockSessionListParams
page, err := client.Beta.Bedrock.Sessions.List(ctx, params)
// page is *pagination.BidirectionalPageCursor[anthropic.BetaManagedAgentsBedrockSessionListItem]
```